# Pull request description: stop blocking on the report-generation tool

**Problem.** Our Messages API service gives Claude a `build_report` tool that is slow to finish. The service holds back its reply to the tool call until the report exists.

**Change.** This branch adopts async tools, which launched on the Messages API on December 9, 2026 and let an application acknowledge a slow call immediately.

1. When Claude calls `build_report`, the service starts the job and answers at once with a `tool_result` block that carries this field:

```json
"status": "running"
```

2. Claude keeps working in the meantime. The service sends the tool's result once the report is ready.
3. The request declares the new wait tool in `tools`. Claude calls it when it has nothing else to do or say until a result arrives.

**Guard.** At launch, support depended on both the platform and the model. We call the Claude API, so the startup check reads `capabilities.async_tools.supported` for the configured model from the Models API and keeps the blocking path if the model lacks support.

**Dependency.** The SDK is bumped to its latest version, which the async tools types required.

**Out of scope.** Our Claude Managed Agents client is untouched. Async tools also reached Managed Agents on December 9, 2026, in beta, where they let an agent keep working and respond to messages while its tool calls run. They are switched on differently there, by setting `async_tools` to `{"type": "enabled"}` at session creation. Because that setting changes how a client answers tool calls, it needs its own pull request and review.